tl;dv's users experienced a 50% increase in the speed of meeting summary generation once Claude was integrated into the meeting intelligence platform, according to the Claude case study on tl;dv. Faster summaries let users reach key meeting insights sooner than before. The case study calls this a rapid "time to aha moment" and says that it significantly boosted customer satisfaction.